A consultant has advised a bakery chain to close two shops on Mondays. The owner asks what he took for granted, what could weaken the result, and what she should know before changing schedules.

His write-up can answer through the analysis documentation template in the `/validate-data` skill of Anthropic's Data Analyst plugin:

```markdown
### Assumptions and Limitations
- [Assumption 1 and why it's reasonable]
- [Limitation 1 and its potential impact on conclusions]

### Key Findings
1. [Finding 1 with supporting evidence]
2. [Finding 2 with supporting evidence]

### SQL Queries
[All queries used, with comments]

### Caveats
- [Things the reader should know before acting on this]
```

The template pairs each assumption with why it is reasonable, each limitation with its potential impact on conclusions, and each key finding with supporting evidence. It also asks for all SQL queries used, with comments, and for caveats the reader should know before acting, which covers the owner's last question.